When automation acts alone, one question to ask is how widely the effects would spread if it failed, an extent known as the blast radius. A Claude marketplace listing on claude.com names blast radius as part of a runaway check directed at that kind of automation. The check belongs to what-if-the-scaler-built-this, the skill included in Lex from SigmaStudioz's plugin "What If the Scaler Built This."